**We reviewed half our business rules last week with the code-modernization plugin. If I run `modernize-review` again, I assume it won't ask about the ones we already decided?**

That's right. The `modernize-review` command of this Claude Code plugin reads `BUSINESS_RULES.md` and, if it exists, `analysis/$system/RULE_REVIEWS.json`, with `$system` being the system's name. Rules already decided there are skipped, and Claude is told to say how many it skipped.

Each rule in `BUSINESS_RULES.md` is a card with a `### RULE-NNN` heading, a Priority and a Confidence. Some cards also carry a suspected defect or an SME question, meaning a question for a subject-matter expert. The command's scope argument then picks from the rules that remain undecided.